**Code review: a Python script for quick, short Claude replies**

A developer submitted a script that uses the `anthropic` Python library and asked how to keep replies fast and brief. The review comments draw on reference answers from the July 2024 Claude Cookbook guide to retrieval augmented generation (RAG), which were written for Claude 3-era models.

**Comment 1: the streaming loop is right.** Streaming delivers text while the response is being generated. The script calls `client.messages.stream()` and then loops over the `text_stream` attribute of the stream:

```python
for text in stream.text_stream:
    print(text)
```

Those are the two pieces that Python streaming needs: the `client.messages.stream()` method, and a for loop over `stream.text_stream`. No change is requested here.

**Comment 2: cap the length.** The script wants short responses, and the parameter for that is `max_tokens`, which limits how long the output can be. Pick a value that fits the brief replies the script expects.

**Comment 3: pre-filling is dated advice.** The author asked about steering the opening of the reply. For Claude 3-era models in July 2024, a developer could guide the response by pre-filling part of it, which meant placing the start of the answer in the messages list as an assistant message. That guidance was written for that model generation.

**Comment 4: reconsider the model.** Latency is the time spent waiting on a response, and model choice is one way to reduce it. Claude models differ in capabilities and performance characteristics. Selecting the one that matches this script's specific need sets the balance between speed and output quality.